Seven ordered stages make up the measured search, which weighs many latency changes to a Claude API workload on an eval:

1. Agree the plan.
2. Run the baseline (the current setup), write five decision rules down, and price the plan with the final re-run held back.
3. Measure caching, then sweep model x effort x thinking.
4. Measure every other change once, then try combinations.
5. Choose two results.
6. Remove each kept change once.
7. Re-run both results in a fresh pass.

The sequence is repeated for each workload.